**Q: Users of my Messages API app sometimes upload dozens of documents in a single turn. Where do I put an extra prompt caching marker so the earlier conversation still gets read from the cache?**

The API searches for cached text only among the last 20 content blocks, and each document is one block. When a request adds 20 or more, also add `cache_control` to Claude's previous reply, so the API checks from there too. If that reply has 20 or more blocks by itself, such as a reply with many citations, put the marker on the user's previous message instead.

If you use the one-hour cache, add `"ttl": "1h"` to this extra `cache_control` as well, because a one-hour marker has to come before any five-minute one.